# Support reply: does an older Claude model on Amazon Bedrock make parallel tool calls?

**Customer question.** "We run `claude-sonnet-4-6` through Amazon Bedrock and haven't moved to a 5.x model. Is parallel tool use available to us, and how do we switch it on?"

**Reply.** It is available, and there is nothing to switch on. Parallel tool use means that Claude may request multiple tools in a single response, and that is the default behavior. You will recognize it by a `stop_reason` of `tool_use` and an assistant turn with several `tool_use` blocks. If your application needs to avoid it, parallel tool use can be disabled.

Your model is one of six supported 4.x models:

- `claude-sonnet-4-6`
- `claude-haiku-4-5-20251001`
- `claude-opus-4-5-20251101`
- `claude-opus-4-6`
- `claude-opus-4-7`
- `claude-opus-4-8`

Your platform is covered too. The feature has stable status on Amazon Bedrock and on Amazon Bedrock (bedrock-runtime). It is also stable on the Claude API, Claude Platform on AWS, Microsoft Foundry, Claude Models on Google Cloud (Anthropic managed) and Claude Models on Google Cloud (Google managed).

The part to check is your own code. When a turn contains several calls, gather the outcomes and send them back in the next user message, with one `tool_result` block for each `tool_use` block. Set each result's `tool_use_id` to the ID of the call it answers. This applies whether you ran the calls together or one at a time, so a handler that posts a separate message after each tool finishes needs to be changed to collect the results first.